**Who blocked labels apply to in Claude's Microsoft 365 connector**

Claude's Microsoft 365 connector applies an organization's blocked Microsoft Purview sensitivity labels to everyone who uses the connector with an account from that organization's Microsoft tenant. This includes people outside the organization's Claude organization. The behavior is part of sensitivity label blocking, a public beta on Enterprise plans that Anthropic announced on November 18, 2026 to stop Claude, on a best-effort basis, from reading labeled files and email.